**How to let only chosen custom tools supply URLs to `web_fetch`**

These steps apply to the `anthropic_beta_bedrock_agent` resource of the Anthropic Terraform provider (public beta), which describes a Managed Agents agent on Amazon Bedrock. By default, the results of all custom tools contribute URLs that the agent's `web_fetch` tool may fetch. The attribute `web_fetch.url_sources.client_tool_results` narrows that set.

1. Confirm that each tool you plan to name is a custom tool in the same `tools` array of the resource. Names in a `client_tool_results` list must refer to such tools.
2. Pick the nested attribute. `client_tool_results` offers four optional ones: `all`, `except`, `none` and `only`. Its sibling `server_tool_results` has the same four. To name the tools whose results count, use `only`.
3. Fill in `only.tools` with between 1 and 128 entries, and give every entry a different name.
4. Set the required `name` string on each entry and copy the tool's name letter for letter. The comparison is exact, so `Lookup_Docs` and `lookup_docs` are different names.

The toolset entry below assumes that a custom tool called `lookup_docs` (an example name) is defined in another entry of the same `tools` array:

```terraform
{
  agent_toolset_20260401 = {
    configs = {
      web_fetch = {
        url_sources = {
          client_tool_results = {
            only = { tools = [{ name = "lookup_docs" }] }
          }
        }
      }
    }
  }
}
```

An empty `only.tools` list is rejected. When no custom tool's results should contribute URLs, choose "none" in place of the list.